Nobody gets automatic feedback in the data pipeline repository where Gareth works, since it is set to **Manual**. He has finished a tricky migration and wants Claude to look it over once, without a fresh review following every later commit.

Code Review, the managed service in which Claude reviews GitHub pull requests, accepts comment commands for this. Gareth, who has write permission, posts a new top-level comment on the open pull request:

```text
@claude review
```

This starts a single review and doesn't subscribe the pull request to push-triggered reviews. `@claude review once` does exactly the same thing. The command suits any moment when one review is wanted now: in a **Manual** repository like Gareth's, or in a repository using one of the other modes when another review is needed right away.